**The shaped-prompt demo in the Claude Cookbook cost optimization guide**

The Claude Cookbook cost optimization demo (August 2026) compared two Claude API calls about the same insurance claim. Both used `max_tokens=4096` and the same system prompt. The open-ended call asked for a detailed adjudication memo and generated 4,096 output tokens at a cost of $0.1585. The shaped call specified a one-line output format with decision, amount and reason fields, and it generated 61 output tokens for $0.0580. The shaped prompt was 63% cheaper.